**Comparing the Prefixed Tool Families of the Sprites MCP Server**

The Sprites plugin in the Claude marketplace lets Claude manage Sprites, which are environments for running code. Its MCP server, the component that supplies the plugin's tools, lists 18 tools in total. Fifteen of them fall into four families that each share a name prefix, and the families differ in size and in the operations they name.

| Family | Count | Tools |
|---|---|---|
| Service | 6 | `service_create`, `service_get`, `service_list`, `service_logs`, `service_start`, `service_stop` |
| Checkpoint | 4 | `checkpoint_create`, `checkpoint_get`, `checkpoint_list`, `checkpoint_restore` |
| Execution | 3 | `exec`, `exec_kill`, `exec_list` |
| Network policy | 2 | `policy_network_get`, `policy_network_update` |

Services form the largest family and network policy the smallest. The service and checkpoint families overlap in three verbs, since each has a create, a get and a list tool. They diverge after that: checkpoints add only `checkpoint_restore`, while services add `service_logs`, `service_start` and `service_stop`.

The execution family is the only one of the four with a bare, unsuffixed tool, `exec`, and the only one with a kill operation, `exec_kill`. It is also the only one without a get tool.

Network policy stands apart in two ways. It has no list tool, although the other three families each have one (`service_list`, `checkpoint_list` and `exec_list`). It is also the only family with an update operation, `policy_network_update`, which is paired with `policy_network_get`.